"Map your organization" is a setup skill in Anthropic's Claude for Nonprofits plugin. Claude asks where the organization keeps each kind of record, such as donor data, grant files, finances, and policies. With memory on, it saves that map for each person. Claude then offers to connect the tools it can't reach yet. Every other skill in the plugin reads the map first, so users don't have to point Claude to the same place for each task.